Inspectors at Wen's agency spend a week or more in the field, and they complain about having to sign in to Claude for Government again when they return. Wen, a tenant administrator, once tried to lengthen the allowed inactivity and found that four days was the ceiling.

The setting is **Session idle timeout**, and its ceiling has risen. Release 2026.11.17.1 of Claude for Government changed the longest value a tenant administrator can set from 96 hours to 28 days, which is 40,320 minutes. Wen can now pick a value that covers a typical field trip, as long as it stays within 28 days.

She should also check what is already saved. With that release, a saved value above 96 hours began to take effect, up to 28 days, so an old large number may now be active.